**Capping time and iterations for Claude in a GitLab pipeline**

A Claude Code job consumes GitLab runner minutes and tokens, so it helps to limit how far one run can go. The beta GitLab CI/CD integration gives you two controls. To cap the total execution time of the job, for instance at 30 minutes, add GitLab's job-level keyword to the job in `.gitlab-ci.yml`:

```yaml
timeout: 30m
```

To cap the number of back-and-forth iterations instead, pass the Claude Code flag `--max-turns` on the `claude` command.